**What does a successful response from `/v1/organizations/me` look like?**

*I'm mocking the Claude API in my tests and figured this endpoint returns a list of organizations. What should my fixture contain?*

Make the fixture a single JSON object, not a list. A successful call to `GET /v1/organizations/me`, the Get Current Organization endpoint, has status 200 and describes the one organization associated with the authenticated API key. The body looks like this:

```json
{
  "id": "12345678-1234-5678-1234-567812345678",
  "name": "Organization Name",
  "type": "organization"
}
```

This shape is the `OrganizationInfo` object. In your mock, keep `id` as a UUID-format string and `name` as a string, and leave `type` set to `"organization"`, since it always has that value.